Only one session needs US inference, and the agent's model has no geography pin. In Claude Managed Agents (beta), a Python developer handles this at creation with a `model` override. Since that object replaces the agent's own rather than merging with it, the model ID (here `claude-opus-5-6`) must appear alongside the geo.

```python
us_agent = {
    "type": "agent_with_overrides",
    "id": agent.id,
    "model": {"id": "claude-opus-5-6", "inference_geo": "us"},
}
session = client.beta.sessions.create(
    agent=us_agent,
    environment_id=environment.id,
)
```

The pinned value comes back at `session.agent.model.inference_geo`.